**Planning for a market study that may outlast thirty minutes**

Before launch, a developer at a craft brewery supplier estimates that its deepest market studies could keep Claude busy for forty minutes. She wants a way to carry on from a pause.

Resumable Messages (beta header `resumption-2026-10-08`) fits: a turn that reaches the server timeout, the time the API works on one request, ends with `stop_reason: "server_timeout"` and can carry a resumption token. Her platform is Claude Models on Google Cloud (Anthropic managed), where a request can end after 30 minutes with no token, ahead of the 60-minute default.

A top-level `server_timeout_minutes` from 15 to 29 lets the turn pause first:

```json
"server_timeout_minutes": 24
```

When the response has a token, she resumes it as she would a `max_tokens` stop. Some stops still have none, so the code must check.